The `anthropic-beta` header and the `thinking.block_binding` setting should travel through a library, proxy or gateway unchanged on their way to the Claude API. They matter on Claude models with preserved thinking, where a caller may want to choose `"drop_block"` for thinking that fails the prefix check, the test that earlier content is unchanged. Code that forwards other people's requests should pass both along exactly as the caller sent them.